**I interrupted during an advisor consultation and everything stopped**

*New to Claude Managed Agents here. My agent was consulting its advisor, I sent a plain `user.interrupt`, and the main agent stopped too. I figured it would only cancel whatever was running at that moment.*

A `user.interrupt` without a `session_thread_id` is session-level, and in Managed Agents (beta) a consultation in progress doesn't narrow its reach. It halts the whole session, every thread including the primary one, and terminates the advisor thread with no advice delivered. The advisor thread is the platform-spawned thread in which the advisor model prepares guidance for the primary thread. When you want the agent to keep working and only skip the advice, put the advisor thread's `session_thread_id` on the interrupt; the agent then continues after a generic notice.